To confirm that a Zoom webhook is properly signed, a Node.js server recomputes the signature and compares it. The message to sign has the form `v0:{timestamp}:{body}`, the key is the webhook secret, the algorithm is HMAC with SHA-256, and the output is hex. Prefixing that hex value with `v0=` gives the string expected in the `x-zm-signature` header. This procedure appears in `setup-zoom-webhooks`, a skill of the partner-built Zoom plugin in anthropics/knowledge-work-plugins.

```javascript
const crypto = require('crypto');
const payload = `v0:${timestamp}:${body}`;
const hash = crypto.createHmac('sha256', WEBHOOK_SECRET)
  .update(payload).digest('hex');
```